The file secret store in MCP Inspector v2 fails loudly on a bad key setup: it refuses to read or write instead of falling back to plaintext. This happens in these cases:

* the key file is missing, unreadable or empty;
* `MCP_INSPECTOR_SECRET_KEY_FILE` is set to an empty value;
* both `MCP_INSPECTOR_SECRET_KEY` and `MCP_INSPECTOR_SECRET_KEY_FILE` are set.

The two variables supply the encryption key through the environment and through a file, respectively.